**Q: A teammate says that once we touch the request settings in our Go agent loop, we have to add Claude's reply and the tool output to the history by hand. True?**

Not in Go. The Claude API's Go SDK tool runner (beta) appends the assistant message and tool results unconditionally, and editing its parameters doesn't switch that step off. Your teammate is describing other SDKs, such as Java, where calling `setNextParams()` in the loop makes the runner skip its automatic append.

The Go runner's parameters live in a public field named `Params`. Whatever you change on `runner.Params` between two `NextMessage(ctx)` calls takes effect on the next API request. For example, this line in the loop body raises the output token limit for the following iteration while history keeps building as usual:

```go
runner.Params.MaxTokens = 2048
```